# Review: a Claude Tag bundle for runners behind the self-hosted Agent Proxy

A team proposed the following Claude Tag bundle, the list of hosts and credentials for Claude Code sessions whose runners use the self-hosted Agent Proxy (public beta). The runners clone over HTTPS and don't use Anthropic-managed git.

| Item | Proposed setting |
| :- | :- |
| Domain entry | `*` |
| Domain entry for the git host | New, methods unchanged |
| Custom connector | Long-lived credential; one broad path prefix with a part blocked; Anthropic API's host under **Allowed websites** |
| **Everywhere** switch | On |

**The `*` entry.** Replace it with specific hosts. The proxy connects to private address ranges, so `*` or any broad wildcard can cover internal hosts as well.

**The git host.** Allowing it is right, but the entry is still **Read-only**, as every new domain entry is. `git clone` needs `POST`, so change the methods to include it, and add no method that sessions don't use.

**The connector's scope.** Remove the Anthropic API's host, trim **Allowed websites** and the path prefixes to what the connector needs, and switch to a short-lived credential.

**The blocked sub-path.** Invert this and allow only the paths that sessions need. A host that disregards letter case or `;` parameters, or that honors a `_method` parameter or an `X-HTTP-Method-Override` header, can accept requests that the bundle doesn't allow. Restrict the credential's permissions at the service itself, and strip override headers for sessions that pass through the proxy.

**Everywhere.** Confirm that this reach is intended. While the switch is on, the bundle and its credential also apply to sessions started at claude.ai/code and to cloud sessions in Anthropic-hosted environments. The team's request hook on the proxy doesn't run for those Anthropic-hosted sessions.